**Q: Before MCP standardized this, which SDK returned which code for a missing resource? I'm debugging against some older servers.**

SEP-2164, the Model Context Protocol proposal created on 2026-01-28, surveyed the SDKs. Eight of them had built-in resource handling, and they used four different codes:

| Code | Label | SDKs |
| - | - | - |
| `-32002` | custom RESOURCE_NOT_FOUND | C#, Rust, Java, Go, PHP |
| `-32602` | InvalidParams | TypeScript |
| `-32603` | INTERNAL_ERROR | Kotlin |
| `0` | generic | Python |

Only TypeScript was already returning `-32602`, the code that SEP-2164 went on to standardize. The table is a snapshot from the time the proposal was written, so it describes those SDK versions and may not match later releases.